**Q: There are several dated computer use tools for Claude and I can't tell which is current. Which one is GA?**

The GA tool is `computer_toolset_20260801`, and it needs no beta header. `computer_20251124` and the versions before it are beta on all five platforms: the Claude API, Claude Platform on AWS, Amazon Bedrock, Vertex AI and Microsoft Foundry.

Some models leave you no choice. Claude Opus 5.6 and Claude Sonnet 5.6 reject the earlier tools, and that includes Amazon Bedrock, so use the toolset with them everywhere. Claude Fable 5.2 and Claude Mythos 5.2 accept the toolset wherever computer use is offered. For a new project on any of these four models, build on `computer_toolset_20260801`.